Answering "What repositories do I have?" requires data from GitHub, which an application can supply to Claude through a GitHub MCP server. In order, the application's server receives the question, obtains the tool list via the MCP client, and forwards question and tools to Claude, which picks a tool. A CallToolRequest triggers the GitHub API call, the CallToolResult is relayed to Claude, and the user gets Claude's finished answer. This sequence is the end-to-end query flow of the Model Context Protocol (MCP).